"Active (legacy)" is the lifecycle status that Anthropic lists for Claude Opus 5.5, whose Claude API model ID is `claude-opus-5-5`. The model is still available, so developers can keep using it. It is no longer the current Opus model, however: that role belongs to Claude Opus 5.6, and Anthropic suggests that users of Claude Opus 5.5 consider migrating to it.